A snippet copied from a colleague's chat message came without its `use` lines, and now a PHP pet adoption portal can't resolve three class names. The developer is trying to define the animal profile that Claude should fill in from shelter notes.

A constrained structured outputs model, meaning a class that defines the response schema and carries field rules, needs three imports from the Claude PHP SDK. Each one sits in a different namespace under `Anthropic\Lib`:

```php
use Anthropic\Lib\Attributes\Constrained;
use Anthropic\Lib\Concerns\StructuredOutputModelTrait;
use Anthropic\Lib\Contracts\StructuredOutputModel;

class Animal implements StructuredOutputModel
{
    use StructuredOutputModelTrait;

    #[Constrained(description: 'Name given by the shelter')]
    public string $name;
}
```

`Constrained`, from `Attributes`, is the attribute placed above properties. `StructuredOutputModelTrait`, from `Concerns`, is the trait used inside the class body. `StructuredOutputModel`, from `Contracts`, is the interface named after `implements`. The interface and trait have similar names, so check that each is paired with its own namespace.